The variance-commentary skill in Anthropic's anthropics/financial-services repository gives Claude a two-part test for deciding which financial lines need commentary. A line is flagged when its absolute variance is at or above the firm's materiality threshold, the size of movement that the firm treats as significant. A line is also flagged when it appears on the "always comment" list. Meeting either condition is enough; both are not required.